`Hub.drain(name)` and `Hub.render(msgs)` handle incoming messages in the Claude Cookbook's async multi-agent orchestration recipe, written in Python. `drain` empties the named agent's inbox, swaps its `asyncio.Event` for a fresh one, and returns the structured messages:

```python
def drain(self, name: str) -> list[dict]:
    msgs, self.inbox[name] = self.inbox[name], []
    self.event[name] = asyncio.Event()
    return msgs
```

`render` turns those messages into text that can be appended to a tool result. Each message becomes an `<agent-message from="...">` block, placed under the header "[Messages received while you were working:]".